# Design note: what the skill-creator evaluation loop in Claude Code produces

The skill-creator plugin evaluates a single skill inside a Claude Code conversation. You begin by asking Claude in ordinary language, for example `evaluate my summarize-changes skill with skill-creator`. Each stage of the loop leaves something you can examine.

| Artifact | Contents |
| :- | :- |
| `evals/evals.json` | Prompts, input files and expected behavior, stored inside the skill directory |
| `grading.json` | Pass or fail for each assertion, with evidence |
| `benchmark.json` | Pass rate, time and tokens, with-skill versus without-skill |
| HTML report | Each output for inspection, plus your qualitative feedback |

**Test cases.** You don't have to write them unaided, because the plugin walks you through the process.

**Isolation.** The plugin spawns one subagent per test case. Every run therefore starts from a clean context, and the plugin records its token count and duration.

**Grading.** Assertions are checked one by one against the output. Storing the evidence next to each verdict lets you see what a pass or fail was based on.

**Cost against benefit.** A skill can raise the pass rate while consuming more tokens and time. The benchmark puts all three measures side by side for both conditions so that you can compare the improvement with the overhead.

**Changes.** A blind A/B between two versions of the skill lets you confirm that an edit is an improvement before you commit it.

**Human judgment.** The review viewer opens the HTML report. Feedback you record there carries forward, since the next iteration reads it.